Marta runs operations for a furniture distributor. Her order history sits in a company database, and every time she wants last month's figures she has to file a ticket with the one analyst who knows which tables matter. She would like to ask Claude directly, but she worries that an assistant without knowledge of the data would give her a wrong number.

Blaze SQL, also written BlazeSQL, is a plugin in the Claude marketplace aimed at this kind of need. According to its listing, it "lets Claude query your database or warehouse with all the necessary context to get the correct answers." The claim has two parts: Claude gets a way to query the database or data warehouse, and it gets the context needed to answer correctly. That promise is the listing's own. Marta can find the plugin at claude.com/marketplace/plugins/blaze-sql, where the page offers an "Add to Claude" button.